**Q: Lots of our Claude API requests share one big system prompt. Where does the cache marker go?**

Put it on the last text block of `system`. The marker is the `cache_control` field, and the block that carries it becomes a breakpoint, the point up to which the prompt is cached:

```json
"system": [
  {"type": "text", "text": "<large shared prompt>", "cache_control": {"type": "ephemeral"}}
]
```

If `system` holds several text blocks, the final one gets the marker so that the cached prefix includes all of them. Should your requests also define tools, this single marker covers those as well, because the Claude API renders `tools` before `system`. The shared text and the tool list need to stay byte-identical across requests, since prompt caching matches on the exact prefix.